Lena's nightly job tests her company's encryption key setup with Anthropic and posts "all good" whenever the HTTP call returns 200. One morning she opened the raw reply and saw that the check had reported a failure while her job was still announcing success.

The job was reading the wrong signal. The Claude API's Validate External Key endpoint (`POST /v1/organizations/external_keys/{external_key_id}/validate`) has Anthropic run an encrypt/decrypt roundtrip against the configured key in the customer's KMS (key management service). A roundtrip that fails can still arrive as an HTTP 200 response, like this one:

```json
{
  "error": "error",
  "status": "failure",
  "type": "external_key_validation"
}
```

The outcome of the test is in the `status` field, not in the HTTP status code. Lena changes her job to parse the JSON body, report success only when `status` is `"success"`, and log the `error` message when it is `"failure"`.